`ANTHROPIC_SMALL_FAST_MODEL_AWS_REGION` is a Claude Code environment variable that overrides the AWS region used for the Haiku-class model. It works with Amazon Bedrock and with Amazon Bedrock Mantle. On Amazon Bedrock it does nothing alone: you must also set `ANTHROPIC_DEFAULT_HAIKU_MODEL` or the deprecated `ANTHROPIC_SMALL_FAST_MODEL`. Without one of those two, Amazon Bedrock runs background tasks on the default Sonnet model or the primary model in the session region, so the override has no effect.